# Stepped load in the MCP Inspector

The MCP Inspector can load test a Model Context Protocol server by calling one of its tools repeatedly and concurrently, then reporting latency and error rates. A run at one concurrency or one rate describes the server at that single load level. It can't show where latency or errors begin to climb. Stepped load answers that question by running consecutive *stages* at rising levels within one run and giving each stage its own summary row.

In the CLI, `--load-steps <list>` runs one stage for each level in a comma-separated list:

```bash
mcp-inspector --cli <server> --method tools/call --tool-name search \
  --tool-arg query=mcp --load --load-steps 10,25,50,100 --load-step-duration 30
```

This command keeps 10 calls in flight for 30 seconds, then 25, then 50, then 100, each for another 30 seconds. The levels are concurrencies here because that is what a level sets by default.

The length of a stage comes from `--load-step-duration`, given in seconds, with a default of `10`. Since that flag and the number of stages fix how long the run lasts, the Inspector refuses `--load-duration` and `--load-requests` in a stepped run. Connections are not rebuilt between stages: they are opened once and serve all of them.

The summary has two layers. Totals across every stage stay at the top level. Beside them, a `stages` array holds one full summary for each stage that ran, and each entry carries three extra fields: `stage`, `stepBy` and `level`. Reading the entries in order shows how the latency percentiles and the error rate change from one level to the next. A run that ends early has entries only for the stages that ran.